Get Plugin Version (`GET /v1/organizations/plugins/{plugin_id}/versions/{version}`), the Claude API endpoint that retrieves one version of a Plugin for Claude Enterprise organizations, accepts two types of credential. The first is an Admin API key that has either the `read:plugins` scope or the `read:org_audit` scope. The second is a Compliance Access Key that has the `read:compliance_org_data` scope. One condition applies to the second type: the endpoint accepts `read:compliance_org_data` only while the Compliance API is enabled.